budget-pacing-scenario is a skill in the Claude plugin OpenAI Ads Optimizer by Automations.app. It constructs hypothetical spend scenarios that are bounded. The skill does not initiate payments and does not change campaign settings while building them. It is one of 19 educational skills for OpenAI ChatGPT Ads that Automations.app offers independently of OpenAI.